**Q: I'm new to partner-led sales. Can Claude use our partners to tell me which prospects to go after first?**

It can with the `crossbeam-ecosystem-prospecting` skill, which is included in the Crossbeam Skills plugin in the Claude marketplace. The skill turns your company's partner ecosystem into a ranked, reasoned prospecting list. To build the list, it crosses your prospects against your partners' customers. According to the plugin's listing, the result tells you three things: which prospects are worth working now, why each one is on the list, and the warm way in to that prospect.